# Comparison: the two routes for storing a rate in Claude for Manufacturing

Anthropic's Claude for Manufacturing plugin can hold a plant's commercial rates either in environment variables or in the plant's rates file.

| | Environment variable | Plant's rates file |
|---|---|---|
| Where the value lives | Available to the running session; not a file in the repository | `## Plant rates` block, kept on the private `Plant rates: <company>` page in the user's Claude account |
| How it gets there | Set in the environment | Written by step 10 of the `onboarding` skill, after the plant has seen the values and said yes |
| Who it suits | Plants wanting the stricter route | Anyone who cannot set a variable, including every Cowork user |
| Precedence | Wins whenever it is set | Used when no variable is set |

The environment route is the same mechanism that `.mcp.json` uses for a connector's settings, such as `${FUSION_MCP_PORT}`, and that a custom connector uses for its credentials. On the rates-file route, the plant profile's `### Commercial rates` section records only each rate's state.

Five values have variables:

| Value | Variable | Sensitive |
|---|---|---|
| Labor rate | `MFG_LABOR_RATE` | Yes |
| Burden / overhead rate | `MFG_BURDEN_RATE` | Yes |
| Margin rules | `MFG_MARGIN_RULES` | Yes |
| Downtime cost per hour | `MFG_DOWNTIME_COST_PER_HOUR` | Yes: derived from the three above, so it inherits their handling |
| Scrap costing basis | `MFG_SCRAP_COSTING_BASIS` | No: internal-only, but not confidential in the same way |

Both routes agree on the format of margin rules. Margin is rarely one number, so each route stores JSON with a `default` margin and `by_customer` and `by_job_type` objects for margins that differ:

```
MFG_MARGIN_RULES='{"default":0.32,"by_customer":{"EXAMPLE-AEROSPACE":0.28},"by_job_type":{"prototype":0.45}}'
```